The PowerShell tool in Claude Code, a preview feature for running PowerShell commands natively, can display an error on Windows for a command that did not fail. These cases are harmless:

* `where.exe` shows `Error: Exit code 1` when it finds no match.
* `fc.exe` and `diff.exe` show `Error: Exit code 1` when the compared files differ.
* `robocopy` exits with a code from 1 through 7 to report a result, such as files copied.

A `robocopy` exit code of 8 or higher is different, because it means the copy failed.